After a model upgrade, a recipe app's backend started failing on every request with a 400 error. The code had long relied on a trick: it ended the conversation with the first few words of Claude's reply already written, so that Claude would carry on from them.

On the Claude API that trick is called a prefilled response, or prefill: a partial assistant message supplied for Claude to continue from. Starting with Claude 4.6 models and Claude Mythos Preview, prefill on the last assistant turn is no longer supported. A request that carries such a prefilled assistant message to one of these models returns a 400 error, which explains the failures.

The developer should remove the partial assistant message from the end of the conversation. Whatever the opening words were meant to enforce can usually be stated as an instruction in the prompt.